In a caption generator for photography studios, one function does two things back to back: it registers the studio with Anthropic and then fires off the first caption request. The developer likes that nothing is registered until it is needed. The app runs on Claude Models on Google Cloud (Google managed).

The registration is a user profile, the record whose ID attributes requests to an end customer, and its timing matters here. A new user profile can take a minute or more to reach Claude Models on Google Cloud (Google managed). The two steps should be separated: create the profile when the studio signs up rather than right before its first request. Profiles for this platform are created in a Claude API organization or a Claude Platform on AWS organization, and the caption request sends the saved ID in the `anthropic-user-profile-id` header.